Plugins that managed settings force-enable can bring their own hooks into Claude Code. Version 2.1.101 made those hooks run in a specific case, namely when `allowManagedHooksOnly` is set. The changelog for that release describes the improvement only for plugins force-enabled through managed settings, in combination with the `allowManagedHooksOnly` setting.